**Migrating from the Claude API to Google Cloud, Anthropic managed. Any gap in which models think between tool calls?**

One gap: Claude Mythos Preview. Claude Models on Google Cloud (Anthropic managed) doesn't list it for interleaved thinking, the feature behind reasoning between tool calls. Everything else matches the Claude API, in both the Messages API and Managed Agents: Claude Fable 5, 5.1 and 5.2; Mythos 5, 5.1 and 5.2; Opus 4.6, 4.7, 4.8, 5, 5.5 and 5.6; Sonnet 4.6, 5, 5.5 and 5.6; and Haiku 5.5. The beta carries over too. Claude Opus 4.5 and Claude Haiku 4.5 interleave in the Messages API only with the deprecated extended thinking and the `interleaved-thinking-2025-05-14` header.